**Q: If I run the commercial-legal cold-start interview with `--side sales`, it skips the questions about my team and escalation, correct?**

Correct. In the cold-start-interview skill of anthropics/claude-for-legal, `--side sales` or `--side purchasing` re-runs only the playbook section, calibrated to that side. Practice setting, role, integrations, team details and the escalation matrix are side-agnostic, so they are not asked again. The answers go into the matching subsection of the practice profile, `### Sales-side playbook` or `### Purchasing-side playbook`. Afterward the `**Active side:**` marker in `## Playbook` is updated to `sales`, `purchasing` or `both`, depending on which sides are populated after the run.